Which assumptions should change between the good year and the bad year? A planning manager at a food producer has dozens of inputs in her model and needs a short list. The 3-statement-model skill in Anthropic's anthropics/financial-services repository names the key drivers for Claude to sensitize, meaning vary, across the Base, Upside and Downside scenarios.

The list has seven entries: revenue growth, gross margin, SG&A %, DSO/DIO/DPO, CapEx %, interest rate and tax rate. SG&A is selling, general and administrative expense, CapEx is capital expenditure, and DSO, DIO and DPO are the day counts for receivables, inventory and payables. The skill has the scenario toggle, a dropdown used with CHOOSE or INDEX/MATCH formulas, sit in the Assumptions tab.